The DCF Model Troubleshooting Guide, part of the dcf-model skill in Anthropic's anthropics/financial-services repository, covers #REF! errors in a discounted cash flow spreadsheet model. It says they are usually caused by formulas that reference the wrong rows after headers were inserted. The guide's solution is either to rebuild with correct row references or to start over following layout planning. As prevention, it advises defining all row positions before any formulas are written.